**Do I have to set a beta header myself to call Managed Agents from C#?**

I've used other beta features of the Claude API and I'm about to add a header by hand for Managed Agents. Where do these calls live in the Anthropic C# SDK, and which header do I attach?

**Answer:** You don't attach one. In the Anthropic C# SDK, the Managed Agents methods sit under `client.Beta`, and each of them adds the required beta header on its own. You reach each resource through its property: `client.Beta.Agents` for agents, `client.Beta.Environments` for environments and `client.Beta.Sessions` for sessions. A call such as `await client.Beta.Agents.Create(...)` goes out with the header already in place, so leave your manual header code out.